**Output format of the LLM judge in the RAG cookbook**

The LLM judge in the July 2024 Claude Cookbook guide on Retrieval Augmented Generation (RAG) is a model that grades end-to-end answers. For each question it compares the Generated Answer, produced by the pipeline, with the Correct Answer. It writes its reasoning in `<explanation>` tags and its verdict, `true` or `false`, in `<is_correct>` tags, and both sit inside `<content>` tags. Claude 3.5 Sonnet filled this role in the recorded run.

```xml
<content>
<explanation>The Generated Answer is correct. ...</explanation>
<is_correct>true</is_correct>
</content>
```